The `content` array of a standard `tool_result` carries the findings of a custom search tool, a developer-built, client-side form of tool search in the Claude API. Each discovered tool appears as a `tool_reference` block:

```json
{
  "type": "tool_result",
  "tool_use_id": "toolu_your_tool_id",
  "content": [{ "type": "tool_reference", "tool_name": "discovered_tool_name" }]
}
```

The `tool_search_tool_result` format isn't for this purpose. It is the server-side format that Anthropic's built-in tool search uses internally, and custom implementations always reply with the shape above.